Access Transparency records Anthropic personnel access to the data it covers, and it can't be turned off once on. On Claude Platform and on Claude Models on Google Cloud (Anthropic managed), it turns on one workspace at a time after any of three actions: turning on Enterprise Frontier Safeguards (EFS, in beta), attaching a customer-managed key, or turning off Anthropic Human Review for the workspace. On Claude Platform on AWS, the triggers are turning on EFS or attaching a customer-managed key.